To hear which permission mode is now active while using Claude Code with a screen reader, change modes from the keyboard instead of typing a command. Each press of `Shift+Tab` in screen reader mode (the opt-in mode that prints plain, linear text) produces a one-time announcement like `[accept edits on]` or `[plan mode on]`. A change made through a command gets no such line, so silence after entering plan mode by command is a known limitation. The command in that case is `/plan`.